Per-session credentials reach a self-hosted Claude Managed Agents worker (beta) through work items. Any work item the worker claims can carry a `secret`, spelled `Secret` in C# and Go, and the worker uses that value in place of the environment service key (`ANTHROPIC_ENVIRONMENT_KEY`). Handling rules are strict. The value goes only into the sandbox serving the session it belongs to, it stays out of images and shared volumes, and it must never be written to a log.